**Worked example: planning a reunion with a personal Microsoft account in Claude**

Dana has a Pro plan and has connected a Hotmail account through Claude's Microsoft 365 connector. She is in chat, using neither "Automatically approve" mode nor "Skip all approvals" mode.

**Gathering.** Dana asks Claude to find last month's emails from the venue and compare them with the budget spreadsheets in her OneDrive. Claude filters messages by sender and date, analyzes the files without any manual upload, and consolidates the figures across them. It also reviews the attendee information on her Outlook Calendar planning calls. No prompt appears, since searching and reading run without asking.

**Acting.** Write tools, which let Claude take actions, are included with a personal account and are on unless turned off under Tool permissions. Dana asks Claude to send the venue a reply, create an event with invitations, rename a spreadsheet and delete an outdated copy. Claude asks first, as it does in this setup before it sends, creates, changes, moves or deletes anything. The deleted OneDrive file goes to the recycle bin. Dana can change each tool under Tool permissions.

**Hitting a limit.** She wants the signed contract forwarded. Claude can't do it, because write tools don't currently support attachments: sending, forwarding and drafting emails with attachments are all unavailable. Write tools are also subject to per-user limits.

**What gets tagged.** The reply to the venue includes a header identifying it as agent-initiated, as does any email that Claude sends, forwards or drafts. The calendar invitations aren't tagged, and neither are drafts that Claude didn't create.